At an architecture firm, employees use claude.ai for drafting proposals. A developer maintains the firm's internal staff-directory tool, and each time people leave or change departments she emails an owner, who updates things by hand in the Organization settings of claude.ai. She searches for a dedicated people-management API and finds none under that name.

The firm has a Claude Enterprise organization, the kind used for Claude apps such as claude.ai. User management there, meaning managing members and groups from code, is done with the Admin API. Each member has one organization role, such as primary owner, organization owner, or user. Groups connect members to custom roles and belong to the parent organization, which holds linked organizations. Her tool first needs an Enterprise Admin API key, which manages the organization through the APIs its scopes cover. With a key covering that API, the directory tool calls the Admin API.